**Q: Say the merchant agent in commerce-agents stages a price change, then someone edits that price before it's approved. My reading is the stale change gets rejected at apply, as long as I hook up a lookup. Do I have that right?**

A: You do. In Anthropic's commerce-agents repository, merchant writes are staged until a person approves them, so the underlying value can shift in between. At apply time, pass the ledger a `live_value` lookup that returns an item's current value. With it, a change staged against a value that has since moved is refused at apply, and the refusal carries a note to re-stage the change from the current value.